**Q: I want every Claude Code session in VS Code connected to Remote Control automatically. If I flip that on, it only affects new sessions, right?**

No, it reaches open ones too. In the Claude Code VS Code extension, type `/` in the prompt box and select **Enable Remote Control for all sessions** from the command menu. It connects sessions to Remote Control automatically, and the change also applies to sessions already open in VS Code.

Turning it off disconnects those open sessions, so keep that in mind if you are relying on a live connection. The entry requires extension v2.1.203 or later, and v2.1.261 or later for sessions in your other VS Code windows.